The code execution tool, the MCP connector for Model Context Protocol servers, the Files API and extended prompt caching were additions to an existing set of Anthropic API features. When Anthropic announced them on May 22, 2025, it said they joined features already available, such as web search and citations, as part of what it called "a comprehensive toolkit for building AI agents."